A slide measuring 10" x 7.5", which is a 4:3 aspect ratio, is the required canvas for a strip profile, the one-page company summary used in pitch books and deal materials. On that canvas the company's brand colors are applied and accent bars mark the section headers. These specifications are part of the `/one-pager` command, which belongs to the Investment Banking plugin in Anthropic's GitHub repository anthropics/financial-services.